**Q: I tune my Claude prompts in a Jupyter Notebook, and a colleague says that was the wrong place to begin. Is a notebook a bad habit?**

No. The July 2024 Claude Cookbook guide "Retrieval augmented generation" calls a Jupyter Notebook a great way to start prompt engineering. Its main advice is to measure prompt performance empirically instead of relying on "vibes" based evals, and the guide does that inside a notebook by scoring retrieval and end-to-end performance independently.

The limit is scale. As your datasets grow larger and your prompts become more numerous, it becomes important to use tooling that scales with you. The guide's choice for that stage is Promptfoo, an open source LLM evaluation toolkit for building automated test suites.